An agent that uploads secondhand furniture listings by clicking through a marketplace's screens works on Amazon Bedrock with Claude Fable 5.2. The developer ports it to the Claude API with the same `tools` entry, of type `computer_20251124`, and receives a 400 error.

That entry is the earlier computer use tool. For Claude Fable 5.2 and Claude Mythos 5.2, Amazon Bedrock is the only platform that accepts it; there, InvokeModel API requests put `computer-use-2025-11-24` in the `anthropic_beta` array of the request body. Every other platform rejects the type.

The replacement is the `computer_toolset_20260801` toolset. The developer declares it in `tools` with no `name` or display dimensions and drops the beta header. Swapping the entry isn't the whole job, because the agent loop, the code that carries out the model's actions, also needs updating for the toolset.